When a connector is added after initial setup of Anthropic's product-legal plugin, the user re-runs `/product-legal:cold-start-interview --check-integrations`. In the plugin config, connector status sits under `## Available integrations` and the user's role under `## Who's using this`, both placed immediately after `## Who we are`. The `## Outputs` heading is also updated so the work-product header varies with the user's role. All of these entries are written after Part 0 of the `cold-start-interview` skill in the anthropics/claude-for-legal repository.